**`query` and `headers` request options**

`query`, a request option of the Anthropic TypeScript SDK, takes the place of whatever query parameters the method would send. Any of those parameters that you still want must be written again inside `query`. The option belongs in the last argument of the call:

```typescript
client.messages.batches.retrieve(id, {}, { query: { baz: "value" } });
```

Headers are handled apart from this. To add a header to a request, use the `headers` option.